**Q: I wrote a Go helper that accepts `*pagination.Page[T]`. Will it work for all the organization user and workspace list calls in the Anthropic SDK?**

It will work for only some of them. In the Anthropic Go SDK, these beta `List` methods under `client.Beta.Organization` are split between two pagination types, `*pagination.Page[...]` and `*pagination.PageCursor[...]`.

Your helper fits these three:

- `Users.List` returns `*pagination.Page[anthropic.BetaOrganizationUser]`.
- `Workspaces.List` returns `*pagination.Page[anthropic.BetaWorkspace]`.
- `Workspaces.Members.List` returns `*pagination.Page[anthropic.BetaWorkspaceMember]`.

These two return the other type, so they need separate handling:

- `Workspaces.RateLimits.List` returns `*pagination.PageCursor[anthropic.BetaWorkspaceRateLimit]`.
- `Workspaces.ServiceAccounts.List` returns `*pagination.PageCursor[anthropic.BetaServiceAccountWorkspaceMember]`.